**Q: I like what Claude Code does in my terminal, but I want that same ability inside my own program. Is there a library for that?**

Yes, that is the purpose of the Claude Agent SDK. An SDK (software development kit) is a library you call from your own code, and this one lets you programmatically build AI agents that have Claude Code's capabilities. You write the code for the agent yourself, and the agent can understand codebases, edit files, run commands, and execute complex workflows.

For TypeScript, the package is on npm and needs Node.js 18 or later:

```sh
npm install @anthropic-ai/claude-agent-sdk
```

Older tutorials may call it the Claude Code SDK, which was its former name.